Which current model should take over from a Claude API model whose name has no Opus, Sonnet or Haiku in it? For the pair retired on July 21, 2025, Anthropic's answer is the Opus model `claude-opus-4-8`. Their deprecation had been announced six months earlier, on January 21, 2025. The pair is `claude-2.0` (Claude 2) and `claude-2.1` (Claude 2.1), and the dates apply to platforms that Anthropic operates.